Why would a scheduled deployment that nobody paused stop starting sessions? In Claude Managed Agents (beta), a cron trigger that cannot create a session for an unrecoverable reason logs a failed run and then pauses the deployment. An archived vault, an archived environment, or an archived subagent still referenced by the agent will do it, the last with the type `agent_archived_error`. To find out which error was responsible, read `paused_reason.error.type` on the deployment, which holds the same value as that run's `error.type`.